**Q: Raw video subscribe for a Zoom Linux bot: same signature as audio, delegate plus a boolean?**

No. In Step 4 of the Meeting SDK Bot (Linux) guide, from the partner-built Zoom plugin (anthropics/knowledge-work-plugins repository), the audio call passes a delegate and `true` for mixed audio, while the video call passes only the delegate. That delegate is an `IZoomSDKVideoRawDataDelegate`, and the helper is reached through `GetMeetingVideoController()` and `GetMeetingVideoHelper()`. Compare the returned `SDKError` with `SDKERR_SUCCESS` to detect a failure:

```cpp
IZoomSDKVideoRawDataDelegate* videoDelegate = new MyVideoDelegate();
SDKError videoErr = meetingService->GetMeetingVideoController()
    ->GetMeetingVideoHelper()
    ->subscribe(videoDelegate);

if (videoErr != SDKERR_SUCCESS) {
    cerr << "[VIDEO] Subscribe failed: " << videoErr << endl;
} else {
    cout << "[VIDEO] Subscribed to video streams" << endl;
}
```